A consultant at a small firm builds most of her client work as slides, sometimes in PowerPoint and sometimes in Google Slides, and she wants Claude to have help aimed at deck design in both. In the Claude marketplace she finds a plugin called Presentations & Slides Design - Automations.app. According to its listing, the plugin offers 23 original presentation design skills for PowerPoint, Google Slides and other decks, so it is not tied to one slide program. Each skill has its own name and job. For example, presentation-brief turns a rough request into a decision-ready brief, and pitch-deck-story builds or revises investor pitch decks. To get the plugin, she opens its page in the Claude marketplace and uses the "Add to Claude" button.